# The Claude Science desktop app as a local application

The Claude Science desktop app runs on the user's own computer rather than as a website, which is why it has no public URL. The app has closed: standalone access ended on December 16, 2026 (January 8, 2027 for Enterprise), and Claude Science is now in Claude. This passage describes the old app.

How it appears depends on the platform. Windows users open it from the Start menu and get a dedicated window. Linux users run the `claude-science` command and work in a browser tab, and on a remote server the sign-in link travels to the browser through an SSH tunnel. On macOS it starts from Applications or the Dock, in a browser tab or, after an update has switched it over, in its own window.

Identity comes from a Claude account, with no API key. In a windowed app on Windows or a Mac, **Sign in on the web** followed by **Continue** opens claude.ai in the default browser for approval. If approval doesn't carry back, the browser-tab and Windows versions offer a fallback: **Paste code instead**, then **Open on web**, approve access, paste the whole code into the app, and select **Continue** if it waits. A setup wizard follows, covering connectors and skills, the websites Claude may access, and memory on or off. Settings can change any of these later.

Storage is local as well. One folder holds the data: `~/.claude-science` on macOS and Linux, `%USERPROFILE%\.claude-science` on Windows. The Linux command goes in `~/.local/bin`, and the Windows app goes in `%LOCALAPPDATA%\Programs\ClaudeScience`, a folder it adds to the user PATH. Apart from that, existing conda installations, R libraries, and shell configuration are not modified.